**Q: Should I save the setup token in our secrets manager for the certificate renewal job? This is a Claude Enterprise MCP tunnel on Docker Compose.**

No. The renewals don't use the setup token, and neither does a running install. With the **Setup token** certificate option, the stack's setup component uses an Owner's token to add its certificate authority (CA) to the tunnel through the tunnel certificate API, which is in beta. After setup passes, the token has done its job and should be revoked right away.

Keeping it alive carries a real risk. Until the setup token is revoked or expires, whoever holds it can add a CA to the tunnel or revoke one. Ask an Owner to revoke it, and then check the tunnel's CAs, because revocation doesn't remove a CA that the token added.